**Q: How does a log entry begin in the legal-clinic plugin's client-comms template?**

With a heading giving the date and time, the direction (in or out) and the medium, followed by three fields. This is the opening of the template from the `client-comms/` folder of Anthropic's Claude for Law School Clinics plugin (`legal-clinic`, in anthropics/claude-for-legal):

```markdown
## [YYYY-MM-DD HH:MM] — [in / out] — [medium]

**Who (student):** [name]
**Who (client side):** [client name, or third-party if call from opposing counsel/etc]
**Duration / length:** [10 min call | 3-paragraph email | 2-page letter]
```

The first field names the student involved. The second names the person on the client side, who can be the client or a third party such as opposing counsel. The third records how long the contact was, as a call's duration or a message's length.